**Subtracting or adding: two agents at a crossword publisher**

A puzzle publisher runs two agents. The grid builder needs nearly everything except the shell. The proofreader needs only to open files and search them.

Claude Managed Agents (beta) supports both styles of limiting `agent_toolset_20260401`. For the grid builder, leave the tools on by default and set `enabled: false` for the unwanted one:

```json
{
  "type": "agent_toolset_20260401",
  "configs": [
    { "name": "bash", "enabled": false }
  ]
}
```

For the proofreader, switch the baseline off with `default_config` and turn on only what it uses:

```json
{
  "type": "agent_toolset_20260401",
  "default_config": { "enabled": false },
  "configs": [
    { "name": "read", "enabled": true },
    { "name": "grep", "enabled": true }
  ]
}
```

The first form is shorter when few tools are removed, and the second is shorter when few are kept.